**A service account listing with no required input**

Nothing has to be supplied to list service accounts with the Anthropic Terraform provider, because the schema of the relevant data source contains no required arguments. Two optional settings are available for adjusting the result: `max_items` limits its size, and `include_archived` brings in archived resources. An empty block is therefore enough for the data source, which is called `anthropic_service_accounts`.

```hcl
data "anthropic_service_accounts" "defaults" {}
```